# Setup review: a Claude Tag plan for a revenue team

An admin submitted this plan for connecting services to Claude Tag, and a colleague reviewed it.

> 1. Connect Salesforce and Gong with my own logins.
> 2. Find separate guides for Google Drive and Gmail.
> 3. Pick BigQuery from the **Add a connector** list.
> 4. Work out the URLs to allow by trial and error.

**On item 1.** Both services have connection guides; with HubSpot they make up the go-to-market category. The logins have to change, though. Always connect a dedicated account for Claude, for example `claude@yourcompany.example.com`, and never a personal one. A connector can be used through Claude by anyone in a channel where it applies, so your personal reach in Salesforce would pass to all members of those channels.

**On item 2.** One Google guide covers Drive, Calendar and Gmail. It sits under knowledge and docs, where the only other entry is Notion.

**On item 3.** You won't find BigQuery in that list. It is marked (custom), and services with that mark are added through **Custom connector** by following their guide. The data warehouse category has two guides, BigQuery and Snowflake, and only BigQuery has the mark.

**On item 4.** Guessing is unnecessary. Every per-service guide gives the **Allowed websites** value, which is the URL to allow for that service. The same guide explains how to create the credential as a dedicated identity and what to paste into the connect form, so it also supplies the steps for fixing item 1.